**We'll have `jira.tools.example.com`, `wiki.tools.example.com` and more MCP hosts over time. Can one parent-domain entry handle them all on self-hosted Claude Managed Agents?**

No. Hostnames are matched exactly, and a parent name doesn't cover its subdomains, so each host gets a line of its own:

```yaml
mcp:
  allowed_hostnames:
    - jira.tools.example.com
    - wiki.tools.example.com
```

The allowlist is empty at the start, which means agents can reach no Model Context Protocol (MCP) server at all until its host is listed in `mcp.allowed_hostnames` and the change has been applied. Repeat both steps for every new host, before saving an agent that uses it. If the settings file already has an `mcp` section, add the entries there.